Second shooters at a wedding photography agency join its Claude workspace with personal `gmail.com` addresses. The agency's developer builds a roster that flags closed accounts, and it works for office staff but stays silent for the photographers. The developer looks for a filter or a stronger key.

Neither will help. In the Activity Feed of Claude's Compliance API, `account_deleted` is an account-level activity, alongside types like `user_logged_out` and `social_login_succeeded`. The feed records these only for members whose email domain the parent organization has verified. A domain such as `gmail.com` cannot be verified by the agency, so the feed does not record account-level activities for members on it, and even a parent organization key has nothing new to return. The roster should treat missing events for those photographers as unrecorded, not as a sign that nothing happened.